A small veterinary supplier has no Kubernetes cluster, only a VM with Docker and Docker Compose. Its sole technician wants Claude to reach the ordering tools on the internal network and is deciding how to lay out the folders.

MCP Tunnels (private beta) connects Claude to MCP servers in a private network, and its Docker Compose method is meant for single-host or VM deployments. The first step is to prepare the deployment directory:

```shell
mkdir -p mcp-gateway/{config,tunnel-data}
cd mcp-gateway
sudo chown 65532:65532 tunnel-data
```

The `config` folder will hold the gateway and cloudflared configuration files, and `tunnel-data` will receive the outputs of provisioning. The `chown` line is needed because the container runs as UID 65532 and `tunnel-data` is bind-mounted into it. Changing the owner lets the container write to that directory.